**Why swapping the advisor mid-conversation can fail**

Partway through a Claude API conversation, pointing the beta advisor tool (`advisor-tool-2026-03-01`) at a different `model`, altering its `caching`, or deleting it can yield a 400. Each of these modifies `tools`, and that makes the thinking blocks earlier in the history invalid. The rejection comes from the history-editing check, in the places where it is enforced. Every account is subject to it on Claude Mythos 5.2, Claude Fable 5.2, Claude Sonnet 5.6 and Claude Opus 5.6.